Pull requests sit idle while a team's Claude API code-review bot finishes its comments. The engineer who owns it already has a theory and tracks her own numbers, and she doesn't want a general audit.

She can pass the theory straight to `/claude-api latency-optimize`, for example "try caching and a smaller model". The named idea becomes the scope. The subcommand says in a sentence or two whether each change fits this code and what it can break, then moves to trying it with the metric, percentile and numbers that she gave.

Other levers (ways to shorten the wait) come up in two cases only: the time lies somewhere her idea can't reach, such as tool execution, or her idea costs money while changes that add no cost move the same part of the task time. Even then they are mentioned once, after hers.